**Q: Am I right that the ZAK thing matters for the host starting a Zoom meeting? I'm building on the macOS Meeting SDK.**

Yes. `ZOOM_ZAK` holds the host authorization token, and the Zoom plugin for Claude lists its requirement as "Host start", meaning it is needed when a host starts a meeting. That comes from the plugin's macOS Meeting SDK environment variables reference in Anthropic's knowledge-work-plugins repository.

The token is obtained through the Zoom REST API token flow. That is a different origin from `ZOOM_SDK_KEY` and `ZOOM_SDK_SECRET`, which the same reference locates in Zoom Marketplace under the Meeting SDK app's App Credentials.